**Questions and answers about the Omni Analytics plugin for Claude**

*If several teams build workflows with Omni Analytics, do they use different data?*
The plugin's marketplace listing says they do not. In its words, "Every workflow you build in Claude draws on the same governed data, so analytics stays consistent across your organization." The statement is the listing's own, and it ties consistency to that shared, governed data.

*Are there tools for dashboard downloads?*
Yes, there are three, and they appear together in this order: `startDashboardDownload`, `checkDashboardDownload` and `fetchDashboardDownload`. All three end in `DashboardDownload` and differ only in the leading verb.

*Which tools refer to content, documents or folders?*
Omni Analytics includes `searchContent` and `getFolder`, along with two tools that name documents, `listDocuments` and `listDocumentQueries`.

*Does the plugin have anything for context files?*
Two tool names mention them, `listContextFiles` and `getContextFile`. The first uses the plural "Files" and the second the singular "File".

*Is there a tool that mentions skills or LLMs?*
Each has one. `listSkills` names skills, and `listLlms` names LLMs, with only the first "L" of "Llms" capitalized.

*Which tool refers to usage?*
That is `queryUsageAnalytics`, the final entry in the plugin's tool list. It comes directly after `listLlms`.